**`api_actor` and `api_key_id`: proving a plugin is your pipeline's own**

`api_actor` with a matching `api_key_id` is the `created_by` value a script must find before it deletes a plugin as its own in the Claude Enterprise Plugins API:

```json
"created_by": { "type": "api_actor", "api_key_id": "apikey_01Nq9vN6rT2zH7uW4bX5mR8s" }
```

The key must be one of your pipeline's. Check the plugin, then every version across all pages of the versions list. Any other value, `null` included, rules out automatic deletion. The inventory also holds plugins that members and administrators created in claude.ai, and a delete removes versions that other people added.